**I'm mapping the claude-for-manufacturing selection record into our own tables. What goes in `awarded`, and is it always there?**

The supplier-bid contract requires `awarded` only for two decisions, `award` and `split_award`. It is a list of objects, and each one carries `bid_ref`, `supplier_id`, `supplier_name`, `breaks`, `tooling_price`, `lead_time_production`, `validity_until` and `approval_status`. Every quantity break gives quantity, uom, unit_price and currency as they appear on the bid. An entry from the contract's sample data looks like this:

```yaml
awarded:
  - bid_ref: SRC-2026-10-14-PN-4471-B-BO/VEND-5120/1
    supplier_id: VEND-5120
    supplier_name: "Example Finishing"
    breaks:
      - { quantity: 50, uom: each, unit_price: 3.10, currency: USD }
      - { quantity: 200, uom: each, unit_price: 2.20, currency: USD }
    tooling_price: 0
    lead_time_production: "5 working days from receipt of parts"
    validity_until: 2026-12-21
    approval_status: approved_single_source
```